**Q: Where does the research summary end up in Research Only mode of the anthropics/healthcare clinical-trial-protocol skill, and what is it built from?**

A: It is written to `waypoints/research_summary.md`. Once Step 1, the clinical research and FDA guidance step, completes successfully, Anthropic's skill has Claude read two waypoint files, which are the saved data files in the `waypoints/` directory. The first is `waypoints/intervention_metadata.json`, which holds the intervention details. The second is `waypoints/01_clinical_research_summary.json`, which holds the research findings. From these Claude is to create a comprehensive, well-formatted markdown summary and save it at that path. The completion message then repeats the location with the line "Research Summary Generated: waypoints/research_summary.md".